Default effort is the value that the effort parameter takes by default on the Claude API, and it varies by model:

| Default effort | Models |
| :-- | :-- |
| `high` | Claude Opus 5, Claude Fable 5.2 |
| `medium` | Claude Opus 5.6, Claude Sonnet 5.6, Claude Haiku 5.5 |

Effort steers adaptive thinking, the mode in which a model decides how much to think. A Claude model that has no listed default effort does not support the effort parameter at all.